**Which MCP Inspector listeners get TLS**

After enabling TLS for the MCP Inspector web backend, the MCP Apps sandbox and the app-origin server still speak plain `http`. This is expected, because the web UI listener is the only one secured by the key in `INSPECTOR_TLS_KEY_PATH` and the certificate in `INSPECTOR_TLS_CERT_PATH`. A deep link beginning with `https://` from the CLI client's `--print-handoff` flag comes from the same configuration: the CLI emits that scheme when both of these variables are set.